**HIPAA status of Managed Agents**

*I'm filling in a feature comparison for Claude Platform. Should the HIPAA cell for Managed Agents say "partial", on the theory that some pieces might qualify?*

Write "not eligible". Claude Managed Agents, currently in beta, is not eligible for HIPAA, and that status extends to all Managed Agents sub-features. No piece is carved out, so agent configurations (the reusable, versioned agent definitions) carry the same status as the rest of the feature.

The confusion may come from zero data retention (ZDR), which does have an exception: Managed Agents is not ZDR eligible, except for self-hosted Managed Agents under Legacy ZDR. That exception is about ZDR, while the HIPAA status applies across all sub-features.